Ravi handles software administration for a large design agency and wants a script that pulls the list of people currently active on the company's Zoom account, in batches, so he can compare it with the staff directory.

The `build-zoom-rest-api-app` skill in the partner-built Zoom plugin (Anthropic's knowledge-work-plugins repository) shows how to list users with pagination, meaning that results are returned a page at a time:

```bash
curl "https://api.zoom.us/v2/users?page_size=300&status=active" \
  -H "Authorization: Bearer ACCESS_TOKEN"
```

This is a GET request to the Zoom REST API's `/v2/users` path. The query string carries two parameters, `page_size=300` and `status=active`, and the only header in the example is `Authorization: Bearer ACCESS_TOKEN`. Ravi puts his own access token in place of the placeholder. If paging behavior confuses him, the skill points to its Common Issues document at `troubleshooting/common-issues.md`.